**Q: I have this allow rule in Claude Code, so auto mode will just let those commands through, correct?**

```
Bash(pnpm dlx *)
```

Not since Claude Code 2.1.327. An allow rule names commands that are permitted, but auto mode ignores certain rules that run any package, and 2.1.327 widened that group. `Bash(pnpm dlx *)` is the example Anthropic gives of a rule that is now ignored.

The release also covered path or version forms of rules that auto mode already ignored, such as this one:

```
/usr/bin/npm run:*
```

An ignored rule doesn't mean the command is automatically blocked. The safety check decides those commands in place of the allow rule.